# True or false: five claims about Claude Tag channels

Each claim concerns Slack channels in the Claude Tag API, which is in beta and limited to Claude Enterprise organizations.

**1. "Plugins and skills must come off a channel before it can be removed."**
False. A channel's plugins, its skills and its channel managers don't block a removal request.

**2. "A `503` on removal means the channel is already gone."**
False. That status appears when the API can't read the settings it needs to check whether Claude is on. Nothing is removed, and the remedy is to send the request again.

**3. "A channel can be reset without losing its sessions and memory."**
True. Clear each setting except a reply mode, which can't be cleared. If the response is `runner_pool_restricted`, resend the request without the environment setting. Afterward the channel inherits whether Claude is on. Its own Claude Tag Bundle attachments stay until you detach each Bundle.

**4. "If a read shows a reply mode, the channel's record can't be replaced."**
False. Replacement can happen when someone sets the channel up again in claude.ai while read-only mode is off. It is possible only for a channel that was set up with no settings and has had no setting stored and no Bundle attached since. A reply mode picked by a person in Slack isn't treated as stored, and neither is a code channel's starting model.

**5. "A field on the object identifies a group direct message."**
False. Its Slack ID looks like a channel's, and once Claude is used in one it gets an ID, appears in lists and can be read. No field flags it, but the error message of a rejected change does.